# Design note: how the hybrid evaluation assembles its parts

This note traces the Python components behind the hybrid search evaluation in the Claude Cookbook guide "Enhancing RAG with contextual retrieval" (September 13, 2024). Hybrid here means semantic search over embeddings combined with BM25 keyword ranking in Elasticsearch.

**Entry point.** `evaluate_db_advanced` takes a `ContextualVectorDB` (the store of contextual embeddings) and the path to a JSONL evaluation set. Its optional arguments are `k_values=None` and `db_name="Hybrid Search"`. It starts this way:

```python
if k_values is None:
    k_values = [5, 10, 20]
original_data = load_jsonl(original_jsonl_path)
es_bm25 = create_elasticsearch_bm25_index(db)
results = {}
```

The caller never passes a keyword index, because the evaluator builds one. Its output is a dict keyed by k, with results and a breakdown by retriever.

**Shared data.** `create_elasticsearch_bm25_index(db)` instantiates `ElasticsearchBM25()` and indexes `db.metadata`. The chunk context that Claude generated for the embeddings is thus the same text that BM25 searches.

**Connection and index.** Constructing `ElasticsearchBM25` is enough to set up the index: the constructor opens `Elasticsearch("http://localhost:9200")`, adopts the name `"contextual_bm25_index"` by default, and calls `create_index()`. The class depends on `Elasticsearch` from `elasticsearch` and `bulk` from `elasticsearch.helpers`. The index has three settings, covering English analysis, BM25 similarity and a disabled query cache:

```python
{
    "analysis": {"analyzer": {"default": {"type": "english"}}},
    "similarity": {"default": {"type": "BM25"}},
    "index.queries.cache.enabled": False,
}
```

**Candidate pool.** Each evaluation query goes through `retrieve_advanced`, which requests 150 candidates from semantic search and another 150 from BM25. That number, `num_chunks_to_recall = 150`, is fixed inside the function and does not vary with k. Both result lists are reduced to `(doc_id, original_index)` tuples, the common identity of a chunk; `chunk_id` is indexed as a field but is not the key used here. A set removes repeats before scoring begins:

```python
chunk_ids = list(set(ranked_chunk_ids + ranked_bm25_chunk_ids))
```